**Keeping temp tables across Redshift Data API calls**

For a later call to see a temp table or a `SET` value established by an earlier one, both must run in one session. With the Amazon Redshift Data API, the first `ExecuteStatement` request opens a reusable session, its response returns a `SessionId`, and each following call sends that `SessionId` back. As the redshift plugin in Anthropic's claude-tag-plugins repository describes, the field that opens the session takes a number in the range 0–86400 and is named `SessionKeepAliveSeconds`:

```json
"SessionKeepAliveSeconds": 300
```